**Decision guide: does Salesforce in Claude fit a team's work?**

Salesforce in Claude is a plugin for working with Salesforce from a Claude conversation. Five questions help decide whether it fits.

**Is the team one that the skills were made for?** The plugin combines prebuilt skills with the Salesforce MCP Server (MCP is the Model Context Protocol). The skills target sales teams, marketing teams, revenue teams and B2B (business-to-business) commerce teams.

**Is the task covered?** Meeting prep, pipeline checks, campaign planning, quote and order management, and updates to Salesforce can all be done while staying in the conversation. For builders, the plugin also supports configuring and customizing Salesforce.

**Do the Salesforce licenses cover the skills wanted?** Skill availability is determined by the Salesforce licenses held. A team that mainly wants to manage quotes and orders, for example, should not assume that every skill will be available regardless of licensing.

**Do users already have the Salesforce permissions that the work requires?** The plugin stays inside each user's existing Salesforce permissions. Those permissions apply to updating Salesforce and to everything else the plugin does.

**Are the right people and accounts ready?** Getting started takes an owner of the Claude organization, who adds the Salesforce connector first and the plugin second. Each user also needs their own Salesforce account, because that is the account they sign in with.